**Q: What order does the plugin-dev toolkit lay out for building a plugin, and which skill goes with each stage?**

Anthropic's plugin-dev toolkit for Claude Code plugins describes a development workflow in five stages:

1. **Design Structure:** the manifest and layout, with the plugin-structure skill.
2. **Add Components:** commands, agents, skills and hooks, with guidance from all skills.
3. **Integrate Services:** MCP (Model Context Protocol) servers, with the mcp-integration skill.
4. **Add Automation:** hooks and validation, with the hook-development skill and its utility scripts.
5. **Test & Validate:** the closing stage, which uses hook-development's utilities.

Hooks appear twice in this sequence, once among the components and again under automation.